The Vulnerability Detection Agent, recipe 06 in the Claude Agent SDK cookbook (anthropics/claude-cookbooks), uses both of the SDK's Python interfaces. Threat modeling happens in a `ClaudeSDKClient` session that follows a bootstrap-then-interview pattern and writes the file `THREAT_MODEL.md`. The find, triage and report stages are chained as separate `query()` calls, and they emit JSON that conforms to a schema.